Stdout from code execution on the Claude API is not always readable. An encrypted result, typed `"encrypted_code_execution_result"`, leaves a Go program with only `ReturnCode` and `Stderr` to print, while a plain `"code_execution_result"` includes `Stdout`, and other types signal a failure through `ErrorCode`. In the Anthropic Go SDK these three outcomes belong to `anthropic.CodeExecutionToolResultBlock`, which can appear when another tool in the request lists code execution in its `AllowedCallers`.

```go
switch b := block.AsAny().(type) {
case anthropic.CodeExecutionToolResultBlock:
    switch b.Content.Type {
    case "encrypted_code_execution_result":
        fmt.Println(b.Content.ReturnCode, b.Content.Stderr)
    case "code_execution_result":
        fmt.Println(b.Content.Stdout, b.Content.ReturnCode)
    default:
        fmt.Println(b.Content.ErrorCode)
    }
}
```